The exercise in Lesson 5 of Claude Academy's AI Fluency for Students course helps learners develop a thoughtful, practical policy for their AI use, one that they will actually follow. It includes a step called Foundation Building, with an estimated time of 10 minutes. During this step, learners go offline, consider everything they have learned in the course, and jot down their initial thoughts.